**Questions and answers on `anthropic_compliance_settings`**

*What is it, and where does it come from?*
It is a data source in the Anthropic Terraform provider, which is public beta software kept in the GitHub repository anthropics/terraform-provider-anthropic. Its job is to report on the organization's Compliance API, specifically whether that API is turned on.

*Which arguments does it take?*
The documented schema shows none. It has no list of required arguments and no list of optional ones. Everything described for `anthropic_compliance_settings` is read-only.

*What does it expose at the top level?*
A single attribute named `state`. Its type is given as Attributes, which means that it comes with a nested schema, and it tells whether the Compliance API is enabled for the organization.

*Is `state` a true-or-false value?*
It is not documented as one. Inside `state` are two nested attributes, `enabled` and `disabled`, whose full paths are `state.enabled` and `state.disabled`. Both are read-only, and both carry the type Attributes, as `state` does.

*What fields sit inside `state.enabled` and `state.disabled`?*
Their nested schemas list no fields. The provider's documentation has a heading for each of the two, with nothing under it.

*Which source address installs the provider that contains this data source?*
The only official address is `anthropics/anthropic`, written in a configuration as follows:

```hcl
source = "anthropics/anthropic"
```

The provider's README warns that a provider runs with access to the user's Anthropic credentials, and that one installed from any other address could read them.